A designer considering a job on a small AI team at a fintech wants to know whether the people there use AI in their own daily work, and whether non-engineers do too. At Qonto's AI Lab, the 15-person team that built AI agents into Qonto's banking and bookkeeping app, they do. According to Anthropic's case study on Qonto, the lab runs on Claude internally, with different tools for different roles. Engineers work in Claude Code daily. Product and design teammates work mainly in Claude Cowork, along with Claude Design. This internal use sits alongside the customer-facing agents, whose most complex work also runs on Claude.